**Q: My lead-triage results came back labeled "ordered by CRM signal" and there's no score column at all. I'm guessing that's deliberate and not a bug?**

It's deliberate. When HubSpot leads score within less than 10 points of each other, the lead-triage skill in Anthropic's Small Business plugin orders them by a fallback ladder of CRM fields, such as lead status and buying role, in place of the composite score. The skill tells Claude never to present that ladder order as a score. Claude is to label the list "ordered by CRM signal" and drop the numeric score column entirely. The stated reason is that the business owner should not be reading precision that does not exist.